**Q: Done with the Sentry triage quickstart. `teardown.py` takes the vault's Sentry credential with it too, yes?**

Yes. In this Claude Managed Agents quickstart, one command does the cleanup:

```bash
uv run python teardown.py
```

It archives the deployment and everything recorded in `claude-lock.json`, and the vault's credential goes with it. The script then removes the deployment ID from `.env` and deletes the lockfile, so a later `./agents/setup.sh` and `deploy.py` start from scratch. If teardown fails partway, fix the cause and run it again. Skipping teardown leaves the cron schedule running.